A smart sprinkler company stores its integration guide as plain strings in a database. A developer writing a Go help endpoint has one matching sentence in a variable named `passage` and is unsure what shape it must take so that the answer can cite it.

The Claude API takes self-retrieved text as a `search_result` block, which the Anthropic Go SDK represents as `anthropic.SearchResultBlockParam`. The passage belongs in its `Content` field, whose type is `[]anthropic.TextBlockParam`. That is a slice, and each element keeps its words in a `Text` field, as in `{Text: "Send the API key in the Authorization header."}`. A single string therefore becomes a one-element slice:

```go
passage := "Send the API key in the Authorization header."

msg := anthropic.NewUserMessage(
    anthropic.ContentBlockParamUnion{OfSearchResult: &anthropic.SearchResultBlockParam{
        Source:    "https://docs.example.com/auth",
        Title:     "Authentication",
        Content:   []anthropic.TextBlockParam{{Text: passage}},
        Citations: anthropic.CitationsConfigParam{Enabled: anthropic.Bool(true)},
    }},
    anthropic.NewTextBlock("How do I authenticate?"),
)
```

After `msg` is sent with `Model: "claude-opus-5-6"`, the endpoint finds the cited text on each `TextBlock`'s `Citations`.